**Q: Some sites only show a menu when the pointer is resting on a heading. Can the browser tool in Anthropic's browser-use-demo do that without actually clicking anything?**

It can, with the `hover` action. That action was added on 12/19/25 to `browser_use_demo/tools/browser.py` in the browser-use-demo of the anthropics/claude-quickstarts repository. It moves the mouse cursor without clicking, and it is built on Playwright's `mouse.move()` API. The demo's changelog describes it as useful for revealing tooltips, revealing dropdown menus, or triggering hover states, so a menu that opens when the pointer rests on a heading is the kind of case it serves.